**Q: I just installed Anthropic's human-resources plugin and noticed a `performance-review` skill. I assumed it was only for managers writing up their reports. Is that right?**

A: That is one use, but the skill is broader. Its description in the anthropics/knowledge-work-plugins repository names four situations. The first is review season kicking off when you need a self-assessment template. The second is the one you mention, writing a manager review for a direct report. The third is preparing rating distributions and promotion cases for calibration. The fourth is turning vague feedback into specific behavioral examples. So someone assessing their own work can run `/performance-review` too, as can anyone who has a fuzzy comment that needs to become a concrete observation about behavior.